A piece of review feedback has to be judged noteworthy twice before it is posted under the pull request review command in anthropics/claude-code-action. The review subagents apply the first filter, because Claude is told to "Instruct each to only provide noteworthy feedback." Claude applies the second filter itself: after the subagents finish, it is to review their feedback and "post only the feedback that you also deem noteworthy." Both steps are written into the `review-pr` command, at `.claude/commands/review-pr.md`.